Graduation season doubles the traffic on a job board whose cover-letter helper runs on Claude. The engineering manager asks two things: how close did last spring's peak come to the ceilings, and do the per-team caps still match the setup scripts?

Both answers start with the Rate Limits API, which returns the limits configured for an organization and its workspaces. For the first question, the configured limits are only half of the picture. Past usage comes from the Usage and Cost Analytics API, and comparing that usage against the limits shows the headroom.

The second question is a workspace audit. An override is a limit value stored on a workspace itself. The developer reads each workspace's overrides through the Rate Limits API and checks them against the values that the provisioning automation expects. The Rate Limits API is part of the Admin API and needs Admin API credentials.